Self-hosting the sandbox in Claude Managed Agents (beta) hands you a list of duties: running the worker hosts, hardening them, limiting their network access, and looking after the environment key that authenticates the worker. On Claude Platform on AWS and Claude Models on Google Cloud (Anthropic managed), the worker uses the platform's credentials in place of that key. Network reach follows your own policy. File mounting, GitHub repository mounting, and the sandbox lifecycle also become yours, whereas Anthropic handles them in a cloud environment.